A legal operations manager at a software company is deciding which of her colleagues should try a new AI tool first. One negotiates deals, another reviews product launches, and a third prepares for lawsuits. She needs to know whose work the tool was designed around.

Anthropic's Legal Productivity Plugin, in the GitHub repository anthropics/knowledge-work-plugins, names four target personas:

- **Commercial Counsel**: contract negotiation, vendor management and deal support.
- **Product Counsel**: product reviews, terms of service, privacy policies and IP (intellectual property) matters.
- **Privacy / Compliance**: data protection regulations, DPA (data processing agreement) reviews, data subject requests and regulatory monitoring.
- **Litigation Support**: discovery holds, document review prep and case briefings.

Her deal negotiator matches Commercial Counsel, her launch reviewer matches Product Counsel, and the colleague preparing for lawsuits matches Litigation Support. All three fall within the plugin's intended audience of in-house legal teams.